Claude Sonnet 4 brought what Warp's team saw as a step-change in coding capability. Until then, Warp's terminal agent had been strong at tasks the team called "shallow but broad": translating natural language commands, navigating CLIs and helping developers find the right syntax. With Sonnet 4 the agent could take on full software development lifecycle work, such as writing code, running tests, reviewing diffs and debugging across a codebase.